**Calling Get Bundle Repositories with curl**

Get Bundle Repositories, a beta Claude API endpoint, lists the GitHub repositories that a Claude Tag Bundle grants Claude write or read-only access to. A curl call looks like this:

```bash
curl https://api.anthropic.com/v1/organizations/claude_tag/bundles/$BUNDLE_ID/repositories \
    -H 'anthropic-version: 2026-10-21' \
    -H 'anthropic-beta: experimental-claude-tag-2026-10-21' \
    -H "Authorization: Bearer $ANTHROPIC_API_KEY"
```

`$BUNDLE_ID` holds the Bundle's identifier, which starts with `capp_`. The key in `$ANTHROPIC_API_KEY` is sent as a bearer token in the `Authorization` header.